Storing objects in `ap-southeast-2` or `ap-northeast-1` places the bucket's contents there and does nothing more: the location of model inference and of Anthropic's data processing stays unaffected. The choice is also permanent for that bucket. Both regions are on the supported list, along with `eu-central-1`, `eu-west-1`, `us-east-2`, `us-west-2`, and the recommended `us-east-1`. Those seven are where you can create the S3 bucket and KMS key for customer-owned storage in Enterprise Frontier Safeguards (beta).